**`change_outcome_unknown` (Claude API)**

`change_outcome_unknown` is an error in the Claude API's Organization reference with HTTP status 503. It means that some of the request's changes may have been saved and others not. The way to finish the work is to send the same request again; changes that were already saved aren't repeated. The `details` field is a `ChangeOutcomeUnknownErrorDetails` object:

```
error_code: "change_outcome_unknown"
```